Lower cost and higher speed are separate goals, and Claude Opus 5.5 has a different option for each. Both are measured against the base rates of $4 input and $20 output per million tokens. A developer focused on spending can take 50% off input and output alike by sending requests through the Batch API. A developer focused on getting output faster, and willing to accept premium pricing, turns to fast mode.